After an Android phone is paired and connected over ADB (Android Debug Bridge), the remaining step is to launch the Zoom Video SDK Flutter app on it. The Flutter setup guide in the Video SDK skill of the Zoom plugin for Claude does this by passing the device ID with `-d` and adding the `--debug` and `--no-resident` flags to `flutter run`:

```bash
flutter run -d <device-id> --debug --no-resident
```